# Three tickets about an EFS S3 bucket on Claude Platform on AWS

A platform team runs Enterprise Frontier Safeguards (EFS, in beta) on Claude Platform on AWS, with customer-owned storage in an Amazon S3 bucket built by Terraform. Three internal tickets arrived in one quarter.

**Ticket: "Anthropic's IAM roles were removed. Can I apply the Terraform file from a clean folder on my laptop?"**
Answer: No. Take the apply command from the header of the bucket's Terraform file and run it again in the folder used the first time, keeping the original region and values. If that folder can't be found, contact the Anthropic account team at once.

**Ticket: "We want to take the bucket off the workspace today, but a Safety Case is open."**
Answer: Hold the change. Respond to the open Safety Case first, and wait for it to close. If the workspace's bucket is changed or removed earlier, Anthropic might never read the response file.

**Ticket: "The old bucket has shown Draining for weeks. When can we delete the storage destination?"**
Answer: On Claude Platform on AWS, it can't be deleted. **Draining** means that a workspace once used the bucket and none does now. One way to end that status is to delete the storage destination, but this platform doesn't allow the delete after a workspace has used the destination, so the bucket continues to show as **Draining**. The other way is to select the bucket for a workspace again. Plan on keeping the bucket and Anthropic's access to it, and talk to the Anthropic account team before removing that access.